**Q: I'm writing an internal glossary for our Claude API team. Is "extended thinking" just a longer name for thinking in general?**

It's narrower than that. Extended thinking is a special case of thinking, and what defines it is that the developer sets a token budget on each request through `budget_tokens`. Claude reasons against that budget first and then begins its answer.

Your glossary entry should also mark it as legacy. The setting (`thinking.type: "enabled"`) is deprecated and exists for earlier models, such as Claude Opus 4.5 and Claude Haiku 4.5. You need it only to get thinking from a model that lacks adaptive thinking, which is the recommended alternative. Claude 4.7 and later models return a 400 error for requests that use it.